**Does it matter where a `tool_removal` message goes in the history?**

*Using the Claude API's mid-conversation tool changes beta from Python. I want to drop `get_weather` partway through and figured I could slot the removal in anywhere.*

Position matters. The removal message must sit immediately before an assistant message or be the last entry in `messages`. It is a system-role message whose block names the tool through a `tool_reference`:

```python
messages.append({"role": "system", "content": [
    {"type": "tool_removal", "tool": {"type": "tool_reference", "name": "get_weather"}},
]})
```

Removing the tool this way keeps the cached prompt prefix, whereas editing `tools` invalidates the entire cache. Send the beta header `inline-tools-2026-09-15` or `mid-conversation-tool-changes-2026-07-01` (the only choice on Bedrock Mantle and Vertex), and use a supported model such as Claude Sonnet 5.6. Claude Sonnet 5 lacks the feature.